**Q: I tried to save a session's files through a container before removing its volume, and the copy failed. The Docker disk is full (self-hosted Claude Managed Agents, Docker Compose, Linux). Are the files stuck?**

You can still get them out. Copying through a container fails when the disk is full, so read the volume directly from the host and write the archive to a different disk. After you stop the session's container, run this on Linux:

```bash
(umask 077 && sudo tar \
  -C "$(docker volume inspect -f '{{.Mountpoint}}' <volume-name>)" \
  -cf - . > <file-on-another-disk>)
```

Check the copy and unpack it. Do all of this before `docker volume rm <volume-name>`, because that command permanently deletes the volume's files.